**A tool that did not exist when the conversation began**

Sometimes a resource appears mid-session and its tool was never listed in `tools[]`. On four platforms, namely Microsoft Foundry, Claude Models on Google Cloud (Anthropic managed), Claude Platform on AWS and the Claude API, the application can put the whole definition into a `tool_addition` block, whose `tool` is then `{"type": "tool_definition", "definition": {...}}` instead of a reference. The beta header that permits this is `inline-tools-2026-09-15`, which also handles changes by reference. Computer use and browser use tools are an exception while the beta lasts and must be added by reference. Mid-conversation tool changes are unavailable on Claude Sonnet 5.